**Where a list of conversations can come from**

A chat product needs a list of conversations and, for each one, rendered messages plus a view of tool use. Claude Managed Agents (beta) sessions can supply both. Treat the sessions as the thread list, then pass a session's event log through a single reducer whose output is messages and tool cards. Anthropic's spreadsheet analyst takes exactly this approach; it is the assistant-ui quickstart, stored under `managed-agents/assistant-ui` in the `anthropics/claude-quickstarts` repository.